**Q: How much easier did Claude make data transformations in Tines, and for whom?**

Stephen O'Brien, who leads the Product team at Tines, said Claude helped create "a profound usability gain of our product, around 10–100x improvement" in complex data transformations. Security analysts are the people affected. O'Brien explained that they previously needed to consult or collaborate with a security engineer to solve a complex data transformation. Anthropic's case study on Tines, a workflow automation platform for security and IT teams, says analysts now complete instantly what used to require security engineers. The 10–100x figure is O'Brien's approximate number, and it refers to usability.